# Troubleshooting: the Claude Code native install fails on Windows

Windows has two native install commands for the Claude Code CLI, one for each shell, so begin by identifying the shell you are in. A prompt that reads `PS C:\` belongs to PowerShell. A prompt that reads `C:\` with no `PS` belongs to CMD.

**Symptom:** `The token '&&' is not a valid statement separator`

You are in PowerShell. Run the PowerShell command:

```powershell
irm https://claude.ai/install.ps1 | iex
```

**Symptom:** `'irm' is not recognized as an internal or external command`

You are in CMD. Run the CMD command:

```batch
curl -fsSL https://claude.ai/install.cmd -o install.cmd && install.cmd && del install.cmd
```

**Symptom:** `claude` is `not recognized` after the installer finishes

The correct check is to open a new terminal window and run `claude --version` there. A working installation prints a version number. When `claude` itself produces `not recognized` or `command not found`, the fix is to verify your PATH.

**Symptom:** Claude Code uses PowerShell as its shell tool instead of Bash

This is the expected behavior on native Windows when Git for Windows is not installed. Git for Windows is recommended there because it lets Claude Code use the Bash tool. Install it from https://git-scm.com/downloads/win if you want Bash. The recommendation does not apply to WSL setups, which do not need Git for Windows.